A solutions architect has meetings with a phone carrier and a concert promoter in one week. Both sell things with fees attached, and he wants examples that show how an assistant treats those fees.

Two verticals in Anthropic's commerce-agents repository apply, both with fictional companies. In `examples/telecom/`, ACME Mobile's storefront shows account context, a plan matrix and server-authored fee disclosures. Its staff portal covers plan mix, price moves that state the lines affected, and protected regulated fees.

In `examples/entertainment/`, the ACME Tickets storefront shows timed holds, waitlists, transfers, a venue map and all-in fee disclosures. Its portal covers event pacing, hold releases that add real capacity, and fee-preserving price moves.

Each example's README has a `Try` part with the turns that `scripts/smoke_chat.py` runs and single prompts alongside what a good answer does.